**Am I right that Binder Gauntlet just assumes E. coli for expression?**

Yes, as a default and under three conditions. The developability checks in the Binder Gauntlet skill (anthropics/life-sciences) treat E. coli cytoplasmic expression as the default host assumption when a binder design contains no cysteine, needs no glycosylation and is under 15 kDa. It remains an assumption rather than a verdict: Claude is also told to note anything about the design that argues for a different choice. So a 12 kDa, Cys-free design with no required glycosylation would start from E. coli cytoplasm, with any contrary evidence recorded next to it.